**I'm trying to get my bearings in Claude Academy's AI Fluency for Creative Work course. How many lenses are there, and what comes after them?**

There are two lenses for analyzing a creative practice: the Value Lens and the Production Lens. The Production Lens looks at Production Constraints (the Time, Effort and Resources that work costs to make) and at Technological Complexity (how technology acts on those constraints). The two lenses are linked, since the course teaches that the Value Lens matters more as production constraints fall. By the end of the Production Lens lesson you have both lenses in hand, and the next lesson introduces the 4D Framework.